A contractor kept up hostile remarks across several threads in anthropics/claude-tag-plugins and has now been shut out for a set time. He wants to know whether he may still post publicly, or write privately to the people he clashed with.

Neither is permitted. His case is Temporary Ban, level 3 of the four Community Impact Guidelines in the repository's Code of Conduct. It covers a serious violation of community standards, including sustained inappropriate behavior. The consequence is a ban from any sort of interaction or public communication with the community for a specified period of time. During that period, no public or private interaction with the people involved is allowed, and that includes unsolicited interaction with those enforcing the Code, so uninvited messages to the leaders are also out. Violating these terms may lead to a permanent ban.